**Advice column: "My agent works in silence and still misses our internal names"**

*A reader writes:* I run overnight log-analysis jobs on `claude-opus-5-6`. Stakeholders can't follow what the agent is doing, and it doesn't know our internal service names. Will more thinking fix both problems? I also can't find the setting in Managed Agents.

*Reply:* These are three separate questions.

Start with what thinking is for. Claude generates text token by token, so without a thinking step its first words are the answer itself, with no space for trying an idea or catching a slip. Thinking creates that space. Multi-step work gains the most, and your job combines three of the prime examples: debugging, analysis and agent work.

It won't teach Claude your service names, though. While thinking, Claude Opus 5.6 restates the problem, tests approaches, checks results and drops dead ends, but its material is still your prompt, tool results and its training. Provide the names in the prompt or through a tool.

The silence is a valid reason to adjust thinking. Long agent tasks that users can't follow is one visibility need, and wanting to see how Claude reached an answer is the other.

You can't find the setting because Managed Agents doesn't have one. Thinking there is always on, Managed Agents sets the configuration, and the agent definition has no `thinking` field. The Messages API is the product where you configure it yourself, through the `thinking` request parameter. For example, `{"type": "adaptive", "display": "summarized"}` fills each thinking block with a readable summary.